The volunteer engineer at a community radio station wants Claude to load next week's shows into the schedule. Show descriptions live on the station's website, but the playout software is an installed program with its own windows and menus.

Because part of the job happens outside any webpage, the computer use tool is the one to pick on Claude Platform. It handles tasks that need a whole desktop, and it works through screenshots and coordinates alone.

The browser use tool (`browser_toolset_20260801`) is meant for work that stays inside webpages. There it gives Claude more to go on: the page's structure, meaning the accessibility tree, elements, forms, and tabs, in addition to screenshots and viewport coordinates. If the station later switched to a web-based scheduler, the whole task would sit inside webpages and browser use would be the fit.